**A message sent just before a new skill arrives**

A user who sends a message right after an admin publishes a skill may get a reply without it, because the Claude Office add-in never holds a chat back for skills. Once the final file of that batch is downloaded, the whole batch becomes usable at once and any open skills list updates. Should the refresh call fail or run past 10 seconds, the existing skills remain. This is the background load of the bootstrap `skills` array in Claude for M365 on third-party platforms.